The campaign-plan skill in Anthropic's marketing plugin has budget optimization principles for managing money during a campaign. It calls for shifting budget monthly based on performance data, with the warning "do not set and forget". It says to account for production costs, not just media spend. It also asks for a contingency of 10-15% to cover unexpected opportunities or overruns.